The `spawn-runner` hook, which submits a runner workload for each spawn request in Claude Code self-hosted environments (public beta on Team and Enterprise plans), must not retry that workload. One order ID, delivered in `CLAUDE_RUNNER_ORDER_ID`, means at most one created workload. Recovery is handled on Anthropic's side: if the runner never registers, Anthropic sends a new request with a fresh order ID after `--expected-spawn-seconds` has passed.